At a manufacturer on Claude Enterprise, the directory groups are named after office sites, so "Leeds" mixes accountants, engineers and salespeople. The IT administrator has been asked for a view of Claude usage by the sales team alone.

Claude smart reports can be filtered by department or cost center when identity provider (IdP) groups don't map to functional teams. The administrator pushes department and cost center as attributes through SCIM, the provisioning route that syncs user data from the IdP. Most IdPs can map those user attributes in the SCIM app configuration to these enterprise extension paths:

- `urn:ietf:params:scim:schemas:extension:enterprise:2.0:User:department`
- `urn:ietf:params:scim:schemas:extension:enterprise:2.0:User:costCenter`

Once values are flowing, they appear as filter options when someone creates a new report in **Analytics > Smart reports**. Smart reports are off by default, so an Owner or Primary Owner must turn them on first.